**`auto` has no model restrictions**

`tool_choice: {"type": "auto"}` is accepted by every Claude model in the Messages API. That includes the models that answer forced tool use (the `any` and `tool` types) with a 400 error: Claude Opus 5.6 and 5.5, Claude Sonnet 5.6 and 5.5, Claude Fable 5.2 and 5.1, and Claude Mythos 5.2 and 5.1. With `auto`, Claude can think or explain before it calls a tool. It can also answer directly and call nothing.